Starting a ticket classification prompt from a blank page is optional, because Claude can produce a first draft for the developer. The tool for this lives in the Claude Cookbook repository, `anthropics/claude-cookbooks`, at the path `misc/metaprompt.ipynb`. It is called the metaprompt recipe, and its purpose is to have Claude draft prompts.